The per-server `timeout` in `.mcp.json` affects the idle window of that MCP server in Claude Code. The idle window is the period a tool call may pass with no response and no progress notification before it aborts with an error, and `CLAUDE_CODE_MCP_TOOL_IDLE_TIMEOUT` (v2.1.187 or later) otherwise governs it. When the `timeout` is at least 1000, Claude Code raises that server's idle window to at least the `timeout` value. For example, a network server whose default window is 300000 milliseconds gets at least 600000 when its `timeout` is 600000.